**Q: So my Zoom App was running fine through ngrok yesterday, I didn't touch the code, and today it's dead. What happened?**

Check whether your tunnel URL changed. For a Zoom App that works and then stops, the Zoom Apps SDK troubleshooting guide in the Zoom plugin (part of Anthropic's knowledge-work-plugins repository) names a changed tunnel URL as the cause, whether the tunnel comes from ngrok, cloudflared or a similar tool. The Zoom Marketplace settings then still point at the old address. The fix is to update every Marketplace URL that points at your tunnel domain, including the home page and the redirect URLs, so go through all of them instead of changing only one.